**Q: How many tools does the ClickUp plugin for Claude list, and what are their names?**

The ClickUp plugin in the Claude marketplace lists 13 tools, which are the named operations that the plugin offers for working with ClickUp. In the order of the listing, they are `getTaskById`, `addComment`, `updateTask`, `createTask`, `searchTasks`, `searchSpaces`, `getListInfo`, `updateListInfo`, `getTimeEntries`, `createTimeEntry`, `readDocument`, `updateDocumentPage` and `createDocumentOrPage`. Going by their names, four concern tasks and one concerns comments. Three more deal with spaces and lists, two with time entries, and three with documents.